Bus stop signs in a transit project show 40 characters per line. The developer set `"maxLength": 40` on the notice text that Claude writes, the request succeeded without complaint, and a longer notice later ran off the display.

Structured outputs on the Claude API make Claude follow a JSON Schema, but string length is an exception. The API accepts `minLength` and `maxLength` and doesn't enforce them. No 400 error signals this, unlike unsupported keywords such as `minimum` or `oneOf`. The length check belongs in the application, as in this Python example:

```python
notice = record["notice"]
if len(notice) > 40:
    raise ValueError("Notice too long for the sign")
```

A lower bound written with `minLength` needs the same treatment. The limitation applies to JSON outputs and to tools with `strict: true`, and some rules differ on Claude 5.5 and earlier models.